Before launching a self-service portal for its field technicians, a solar installer must decide what permissions the portal's key should hold. The portal will bring some people into the company's Claude organization as ordinary users and others in the managed role.

Invitations in Claude Enterprise go through the Admin API endpoint `POST /v1/organizations/invites`, authenticated with an Enterprise Admin API key. Such keys carry scopes, which are permissions matched to the request being made. Every invite needs `write:members`. An invite whose `role` is `managed` needs `write:rbac_groups` as well.

| Invite `role` | Scopes on the key |
| --- | --- |
| `user` | `write:members` |
| `managed` | `write:members` and `write:rbac_groups` |

The installer's portal sends both kinds, so its key carries both scopes. A `user` invite also needs `write:rbac_groups` if it passes a non-empty `rbac_group_ids`.